The "Model Context Protocol" (MCP) section of the Claude Academy course "Building with the Claude API" has ten lessons: Introducing MCP, MCP clients, Project setup, Defining tools with MCP, The server inspector, Implementing a client, Defining resources, Accessing resources, Defining prompts, and Prompts in the client. A quiz on Model Context Protocol follows them.